Priya is building a meeting notes tool and has reached the point where her client asks Zoom RTMS for live transcript text. She wants to know which settings decide what language that text arrives in.

The RTMS data types reference in the Zoom plugin's rtms skill, a partner-built plugin in Anthropic's knowledge-work-plugins repository, lists two controls that transcript media handshakes now use. The first is `src_language`, the fixed requested transcription language. The second is `enable_lid`, a boolean switch for Language Identification, which governs whether RTMS may change languages during transcription.

Priya therefore has two decisions to make. She picks the language to request in `src_language`, and she decides whether RTMS may move away from it. With `enable_lid: true`, or with the field omitted, RTMS can switch automatically. With `enable_lid: false`, it stays on `src_language`.